**Q: How do I get our managed MCP allowlist to apply in Chat and Cowork in the Claude desktop app, not just in the Code tab?**

Set the managed key `desktopMcpServersListScope` to `"all"`, which needs Claude Desktop v6.28899.2 or later. In `managed-settings.json`:

```json
{
  "allowedMcpServers": [{ "serverName": "tickets" }],
  "desktopMcpServersListScope": "all"
}
```

With `"all"`, the app checks user-added servers against both `allowedMcpServers` and `deniedMcpServers` in local Code tab sessions. It also checks them in Chat and Cowork, but there it covers only servers in `claude_desktop_config.json`, and desktop extensions aren't included. SSH sessions are checked as well in Claude Desktop v7.37095.0 or later.